Copying a token-fetching step from one repository to another seemed enough to the developer of a beekeeping journal app. The original workflow reaches the Claude API, while the copy gets no signed proof of identity from GitHub. A few lines above the steps were left behind.

Those lines grant the permission that Workload Identity Federation (WIF) depends on. WIF exchanges a GitHub identity token for a short-lived Anthropic access token, and GitHub issues identity tokens only to jobs that explicitly request them. The request is a `permissions` block:

```yaml
permissions:
  id-token: write
  contents: read
```

`id-token: write` is the required entry, shown here alongside `contents: read`. The block can be declared at the workflow level or at the job level, and either placement satisfies the requirement. Once the journal app's copied workflow declares it, the job can ask GitHub for its identity token.